**Q: Do I have to spin up a local web server so people can view the custom page I built for our Claude hillclimb?**

A server is unnecessary when the page is built to the rules. A custom eval or hillclimb page, meaning one you write in addition to the builder's `report.html`, loads nothing from the network: no CDN scripts, no CDN fonts, no remote images. It also carries this policy in a `Content-Security-Policy` meta tag, which blocks embedded content from fetching anything:

```
default-src 'none'; script-src 'unsafe-inline'; style-src 'unsafe-inline'; img-src data:
```

Built that way, the file opens straight from `file://`, and the eval data stays on the machine. Scripts and styles go inline, and images go in as `data:` URIs.